**Q: My understanding is that GPL v3 binaries and their source have to sit on the same server. Correct?**

No. Under section 6(d) of the GNU GPL v3.0, the license that THIRD_PARTY_NOTICES.md in anthropics/skills reproduces for FFmpeg 7.0.2, object code offered from a network server may have its Corresponding Source (the source needed to generate, install, run and modify it) on a different server. You or a third party can operate that server, but it must support equivalent copying facilities, and you must maintain clear directions next to the object code saying where to find the source. Handing hosting to someone else does not shift the duty: whichever server holds the source, you remain obligated to keep it available for as long as needed to satisfy these requirements.